While debugging a fleet-telematics agent, an engineer notices a fully readable access token in the sandbox's command output. She had stored the provider's client secret so the agent would never see it, and assumed tokens obtained with it would be hidden too.

Claude Managed Agents (beta) substitutes `environment_variable` vault credentials in one direction: outbound. The placeholder becomes the real secret as a request leaves, but responses aren't redacted. When a client trades the stored secret for a session token, as in an OAuth client-credentials grant, that token comes back into the sandbox in the clear.

For exchange-based flows, her own backend should perform the exchange and put the resulting token in the vault as the `secret_value`, in place of the client secret. The agent then handles only a placeholder for that token. Secret values can be updated later. This credential type isn't yet supported with self-hosted sandboxes.